**`~/.claude/skills/` in Claude Code**

`~/.claude/skills/` is a folder from which Claude Code loads skills, and it lets you try a custom skill from the terminal without uploading it. Copy the whole skill folder there so that the instruction file ends up at this path:

```
~/.claude/skills/my-skill/SKILL.md
```

Then start `claude` in any project. This isn't the only location: Claude Code also loads skills from a project's `.claude/skills/` folder and from plugins.